In the privilege-log-review skill, from the litigation-legal plugin of Anthropic's claude-for-legal repository, "uncertain" is the default state. Any privilege log entry that is neither confidently privileged (✅) nor confidently not privileged (❌) is marked ✅ + ⚠️, which keeps the privilege designation and flags the entry for an attorney. The skill tells Claude not to withhold a privilege designation on its own assessment of a subjective test.